Zero Data Retention (ZDR) for Claude Code does not extend to artifacts. Anthropic's Claude changelog makes this point in announcing that Claude Enterprise organizations with ZDR for Claude Code can use artifacts in chat and Claude Cowork on desktop. Its advice to these organizations is to check that artifacts fit their data policies first, before an Owner switches them on.